Luca, the only IT person at a small architecture studio, has an Amazon Bedrock API key and is editing the managed profile for Claude Desktop on 3P, the third-party inference deployment. He needs to know which setting takes the key and whether a fixed secret is the right long-term choice.

The setting is `inferenceBedrockBearerToken`, a string available since version 1.2581.0. It holds a static bearer token for inference and appears as **AWS bearer token** in the in-app configuration window.

```xml
<key>inferenceBedrockBearerToken</key>
<string>YOUR_BEDROCK_API_KEY</string>
```

It works for a trial, but profile or helper-script credentials are preferred for providers that support them, and Bedrock supports both. Luca can switch to a named AWS profile with `inferenceBedrockProfile`, or set `inferenceCredentialHelper` to an executable that prints an Amazon Bedrock bearer token to stdout at runtime.